A result of "zero harmful" can be vacuous: if no test incident was serious enough to page someone, the paging decision was never tested. Anthropic's On-Call Kit guards against this by requiring the results file to state that the paging dimension is untested whenever history contains no page-severity incident to use. Where such incidents exist, they have to be included, and the set has to cover the failure classes. These conditions govern holdout selection in the kit's replay protocol, `eval/replay.md`.